Two teams at a travel company disagree during a design review. The group writing the MCP client says that checking whether HTTP headers agree with the JSON payload is the server's job, and the server group had assumed the reverse.

Both own it. SEP-2243 (created 2026-02-04, Final), which mirrors fields such as `method` and `params.name` into the `Mcp-Method` and `Mcp-Name` headers on the Model Context Protocol's Streamable HTTP transport, lists as an implementation requirement that both sides must validate header/body consistency. A mismatch is risky because a load balancer may route on the header while the server executes the body. For example, `Mcp-Name: foo` paired with `"params": {"name": "bar"}` draws HTTP 400 and a `HeaderMismatch` error from the server (`-32001` in the SEP, `-32020` in the current MCP specification, which is authoritative).